An analyst at a nonprofit is adding "Next" and "Previous" buttons to a small tool that shows the batch jobs her organization has sent to Claude. Her first idea is to download the entire history and slice it locally.

The Claude API's List Message Batches endpoint (`GET /v1/messages/batches`) already returns the values those buttons need. Every response carries `last_id`, the last ID in the `data` list, and `first_id`, the first ID in that list. For "Next", she sends `last_id` back as the `after_id` query parameter. For "Previous", she sends `first_id` back as `before_id`.

```bash
# Next page
curl "https://api.anthropic.com/v1/messages/batches?after_id=$LAST_ID" \
    -H 'anthropic-version: 2026-10-21' \
    -H "Authorization: Bearer $ANTHROPIC_API_KEY"

# Previous page
curl "https://api.anthropic.com/v1/messages/batches?before_id=$FIRST_ID" \
    -H 'anthropic-version: 2026-10-21' \
    -H "Authorization: Bearer $ANTHROPIC_API_KEY"
```

Both IDs can be null, so she checks them before reuse.